**Q: Our company is based outside Japan and Korea. I heard the Claude reseller program was meant to expand beyond those two countries. True?**

Yes, that was Anthropic's stated plan. In its announcement of the reseller program for the Claude Partner Network, Anthropic said: "In the coming months, we'll add more partners and countries to the reseller program." At launch, the program covered Japan and Korea with nine initial partners that sell Claude to their customers. Anthropic also noted that businesses can still buy Claude directly from Anthropic, or through Amazon Bedrock, Google Cloud and Microsoft Foundry, alongside the reseller route.